Brand Voice, the Tribe AI plugin for Claude Cowork, gives its discover-brand skill several tips for locating brand materials in Notion. Searching for the company name plus the word "brand" finds company-specific guidelines. Databases titled "Brand Assets", "Marketing Resources" or "Content Library" are worth checking. The tips also direct attention to pages tagged with "brand", "marketing" or "style".